**Preparing a retro or sprint planning board with Claude**

A team that needs a Miro board for a retro, a sprint planning session or product strategy work can have Claude produce it from scratch. The result is a layout ready to run, assembled from frames, sticky notes, cards, tables, docs and images. Claude does this through the Miro connector, the integration with Miro that appears on the claude.com marketplace.